A locally running server and four skills make up one accessibility plugin in the Claude marketplace. The skills are named `mcp-setup`, `mcp-usage`, `mcp-audit` and `mcp-generate-instructions`. The server is the Axe MCP Server, labeled "Runs on your computer" under the heading "What's included." Together these components form Axe Accessibility, Deque's toolkit for coding agents.